Shift tables are how Anthropic's clinical-trial-protocol skill (anthropics/healthcare) summarizes laboratory safety data. They show movement from baseline CTCAE grade, a severity grade, to the worst post-baseline grade for hemoglobin, ANC (absolute neutrophil count), platelets, creatinine, ALT, AST and bilirubin. The skill also asks the protocol to define thresholds of Potentially Clinically Significant (PCS) values for each parameter. Its examples are hemoglobin <8 g/dL, ANC <1.0 × 10^9/L, and ALT >3× ULN (upper limit of normal).